**Q: I'm new to this plugin. Do I have to wait until everything is finished before running the verify step in Harness Loop, and what do I get out of it?**

You don't have to wait for everything. The harness-verify skill, stage 5 of Harness Loop by Thinh Le, is used after review and also per slice as slices land, a slice being one piece of the settled technical design implemented in stage 3.

The skill does two things: it cross-reads every seam from both sides, and it runs the project's own checks. The two sides of a seam are the producer and the consumer, as the description of the verifier agent, which owns this stage, puts it. What you get at the end is a single verdict.